**List Environments on Claude Platform on AWS**

Claude Platform on AWS serves the beta List Environments method at `https://aws-external-anthropic.$AWS_REGION.api.aws/v1/environments`. The curl request is signed with `--aws-sigv4`, takes the AWS access key ID and secret through `--user`, and sends the session token as `x-amz-security-token`. It also carries `anthropic-workspace-id`, the API version and the Managed Agents beta header.

```bash
curl https://aws-external-anthropic.$AWS_REGION.api.aws/v1/environments \
    -H 'anthropic-version: 2026-10-21' \
    -H 'anthropic-beta: managed-agents-2026-04-01' \
    --aws-sigv4 "aws:amz:$AWS_REGION:aws-external-anthropic" \
    --user "$AWS_ACCESS_KEY_ID:$AWS_SECRET_ACCESS_KEY" \
    -H "x-amz-security-token: $AWS_SESSION_TOKEN" \
    -H "anthropic-workspace-id: $ANTHROPIC_AWS_WORKSPACE_ID"
```